`@aws-sdk/client-bedrock`, `AWSSDK.Bedrock`, `github.com/aws/aws-sdk-go-v2/service/bedrock`, `software.amazon.awssdk:bedrock` and `aws-sdk-bedrock` are AWS's Bedrock client for TypeScript, C#, Go, Java and Ruby, in that order. Anthropic's example for listing the models available on Amazon Bedrock requires this client on top of the Anthropic SDK used for calling Claude.

```bash
npm install @aws-sdk/client-bedrock
dotnet add package AWSSDK.Bedrock
go get github.com/aws/aws-sdk-go-v2/service/bedrock
```

Java adds `software.amazon.awssdk:bedrock` to the build, and Ruby adds `gem "aws-sdk-bedrock"` to the Gemfile.